"Which object do I call to record?" asks Mei, a junior developer at a tutoring company. She has a working session in the Zoom Video SDK for Web and a `client` object for it, but she can't see where the controls for saving a session live.

They live on a separate object, the recording client, which `client` returns. The cloud recording guide in the Zoom plugin (a partner-built plugin in Anthropic's knowledge-work-plugins repository) obtains it after joining the session:

```javascript
// Get recording client after joining session
const recordingClient = client.getRecordingClient();
```

Cloud recording methods such as `canStartRecording()`, `startCloudRecording()`, `stopCloudRecording()` and `getCloudRecordingStatus()` are then called on `recordingClient`. Mei places the `getRecordingClient()` line after her join step and keeps the result for the rest of her recording code.